The Contact Center iOS 5-Minute Preflight Runbook, part of the partner-built Zoom plugin in Anthropic's anthropics/knowledge-work-plugins repository, is organized as eight numbered steps. The first five are confirmations, taken in this order: integration surface, required credentials, lifecycle order, event/state handling, and cleanup plus upgrade posture. Step six is a set of quick probes, step seven is a fast decision tree that maps symptoms to likely causes, and step eight, titled "Source Checkpoints", lists official Zoom docs and raw docs.